**Which personal setting changes reach the compliance feed**

Not every personal setting a user edits is logged by Anthropic's Compliance API. Memory (`enabled_saffron`) and `past_chat_search_enabled` count when saved for one organization. The Claude Code settings covered are `claude_code_pr_steward_enabled`, `claude_code_pr_steward_instructions` and `claude_code_workflows_enabled`. The rest of the list is `web_search_enabled`, `mcp_tools_enabled`, `google_calendar_integration_enabled`, `cowork_global_instructions`, `conversation_preferences`, `cli_op_permissions_enabled`, `artifacts_enabled`, `analysis_tool_enabled` and `account_advisor_memory_enabled`. A change to any of these fourteen appears as `claude_user_settings_updated`. Settings outside the list can still turn up in older events.